Before paying for a full test run of her insurance-claims assistant, a developer wants a quick trial that tells her something about both the light requests and the expensive ones. She is not sure which tasks to pick or how many times to run them.

The baseline step of Anthropic's single-agent-loop-kit skill specifies this trial, which it calls the probe. It runs two tasks, the cheapest one and the one expected to be heaviest, as their own variant named `probe`. A variant is a named run whose results are stored separately. The cheap task gets two reps (repetitions) and the heavy task gets one. To find the heavy task, the step points to the kit's inventory of agents: its `context_read` column says which agent reads the most, and that agent's tasks are the heavy ones.